**Auditing a mixed fleet for manual thinking budgets**

*We run several Claude generations, and every request sends `budget_tokens`. Which ones are fine and which break?*

`budget_tokens` belongs to extended thinking, where you set the budget yourself with `thinking: {type: "enabled", budget_tokens: N}`. Sort your Claude API traffic into three groups:

* **Claude 4.7 and later:** The API returns a 400 error, so move these requests to adaptive thinking, `thinking: {type: "adaptive"}`.
* **Claude Opus 4.6, Claude Sonnet 4.6 and Claude Mythos Preview:** The budget is accepted. Extended thinking is deprecated on the Claude 4.6 models, so consider moving.
* **Claude 4.5 and earlier:** Keep the budget. Extended thinking is the only kind these models support, and getting adaptive thinking requires migrating to a more recent model.